Deleting one account-level Zoom Team Chat channel and deleting several in a batch call for different granular OAuth scopes, according to the scope tables in the Zoom plugin of `anthropics/knowledge-work-plugins`. The batch endpoint takes `team_chat:delete:channels` or its `:admin` variant. A single deletion belongs to a family that also covers fetching and editing a channel at the account level: `team_chat:delete:user_channel`, `team_chat:read:user_channel` and `team_chat:update:user_channel`, all three of which are also listed with the `:admin` suffix.